**`context: fork` is not a conversation fork**

The `context: fork` setting in a Claude Code skill's frontmatter doesn't run the skill in a fork of the current conversation, despite its name. A conversation fork hands a subagent everything discussed so far. `context: fork` starts a new subagent whose prompt is the skill content and which has no view of the history. When the task depends on that history, fork the conversation instead of using `context: fork`.